# Code review: a `spawn-runner` hook for Claude Code on-demand runners

In Claude Code self-hosted environments (public beta on Team and Enterprise plans), the orchestrator runs a `spawn-runner` hook per spawn request to create one runner. In this draft, `submit_job` stands for the team's own provisioning helper.

```bash
name="runner-${CLAUDE_RUNNER_SESSION_ID}"
echo "spawning for $CLAUDE_RUNNER_ACCOUNT_EMAIL"
until submit_job "$name" "$CLAUDE_RUNNER_WORK_ORDER_FILE" --capacity 4; do
  name="${name}-x"
done
```

**Wrong dedup key.** A re-request repeats the session ID with a new order ID, so a workload named after the session isn't created again while the first exists. Build a deterministic name from `CLAUDE_RUNNER_ORDER_ID`, which is opaque, unique per spawn request and safe for Kubernetes resource names, and let the platform reject duplicates. `CLAUDE_RUNNER_ACCOUNT_ID` is no dedup key either; it serves per-account routing, quota or chargeback.

**Logged email.** `CLAUDE_RUNNER_ACCOUNT_EMAIL` is personally identifiable information and shouldn't be logged. To tie the work order to the request that created the session, use `CLAUDE_RUNNER_CORRELATION_ID`. The target environment is in `CLAUDE_RUNNER_POOL_ID`, in `ccpool_...` form.

**Path passed through.** The orchestrator deletes the temp file at `CLAUDE_RUNNER_WORK_ORDER_FILE` once the hook exits. Copy the signed work-order JWT into the workload, for example as a Kubernetes Secret on the Job, and never log it. The runner registers with it in place of the environment secret, through `--environment-secret-file` or `SELF_HOSTED_RUNNER_ENVIRONMENT_SECRET`.

**Retry loop.** One order ID allows at most one created workload. Remove the loop: if the runner never registers, Anthropic sends a fresh order ID after `--expected-spawn-seconds`.

**Capacity.** Start the runner with `--capacity 1`. A session-bound work order registers one runner tied to that session, so extra slots never get work, and the runner logs a startup warning.